Supplying a meeting's password when joining through the Zoom Meeting SDK for Web in Client View (the full-page Zoom interface driven by the `ZoomMtg` object) calls for attention to capitalization. The payload for `ZoomMtg.join()` expects the key with an uppercase W in the middle, so the correct spelling is `passWord`.

```javascript
const joinPayload = {
  signature: signature,
  meetingNumber: meetingNumber,
  userName: userName,
  passWord: passWord
};
```